**What to do with Claude's first draft**

An imperfect first reply from Claude is normal, since an opening prompt seldom lands exactly on the result you want. People who use Claude well read that draft, note which parts succeed and which fall short, and continue the conversation with refinements. They do not expect a single request to finish the job. This habit of treating the first prompt as a beginning is called the iteration mindset.